**Q: Could you walk me through what the Zoom plugin's `RawVideoCapture` class does each time a frame comes in? I'd like to save frames to disk the same way.**

In the Zoom plugin's Windows Video SDK example, `onRawDataFrameReceived` first returns if the data pointer is null, then locks a `std::mutex`. It reads the dimensions with `GetStreamWidth()` and `GetStreamHeight()` and compares them with the stored values to detect a resolution change. Next it computes the plane sizes and writes the Y, U and V buffers, in that order, to a file that the constructor opened with `std::ios::binary`:

```cpp
size_t ySize = width * height;
size_t uvSize = ySize / 4;  // Quarter resolution

if (m_outputFile.is_open()) {
    m_outputFile.write(data->GetYBuffer(), ySize);
    m_outputFile.write(data->GetUBuffer(), uvSize);
    m_outputFile.write(data->GetVBuffer(), uvSize);
}
```

It then increments the frame counter and logs progress every 100 frames.